**Q: I maintain an MCP server and wish a tool could express a preference about models, and that annotations were broader overall. Has anyone proposed either?**

Two proposals carry titles matching those wishes. SEP-2417 is called "Model Preferences for Tools" and was authored by @ProductOfAmerica. SEP-1984 is called "Comprehensive Tool Annotations" and was authored by @sambhav. SEPs are the proposals through which the Model Context Protocol specification is changed, and both of these had Draft status in the MCP Tool Annotations Interest Group charter dated 2026-04-20. The group placed the two on its initial discussion agenda, a list described as not exhaustive and expected to evolve. The Interest Group can review them and make recommendations, but it does not decide specification changes.